Comparing two weeks of agent logs, a finance analyst named Patrice saw some reported costs come out about ten percent higher for similar work, right after the engineers upgraded a library. The affected responses all reported `inference_geo: "us"`. The library is the Claude Agent SDK for TypeScript. Version 0.3.239 made `total_cost_usd` and `modelUsage.costUSD` include the 1.1× multiplier for US-only inference (data residency) when the response reports `inference_geo: "us"`. The multiplier is tied to that condition on the response. Patrice had been multiplying those rows by 1.1 in his spreadsheet as a correction. For logs written by 0.3.239 or later he removes that step, because both fields already contain the multiplier and applying it again would overstate the cost.